A consultant who sells training packages asks Claude for a full briefing on a small agency. Common Room knows its name and location and little else, and he would rather see the holes than read a padded report.

That is what the account-research skill of the Common Room plugin, from Anthropic's knowledge-work-plugins repository, prescribes for sparse or missing data. Claude is told not to fill the briefing template. It shows only what was returned and lists what's missing. For a company with no record at all, it writes "Not in your workspace".

Extra information can still appear, kept apart. Fields from Prospector, which holds companies outside the workspace, go under their own label, and web findings go under theirs. The consultant can tell at a glance which details are Common Room data and which came from elsewhere.